Claude Design supports editing an artboard, the canvas frame for one screen, by hand. Clicking an element selects it, double-clicking text lets the user retype it, and dragging moves an element. The toolbar adds text, notes, shapes and new artboards. Properties displays the settings of whichever element is selected. These edits save as they are made.